# Code review: a shell export that stops after one page

**Submitted change.** A bash job exports Claude chat project activity from the Claude API's Get Chat Project Usage endpoint, which serves organizations on a Claude Enterprise plan:

```bash
curl https://api.anthropic.com/v1/organizations/analytics/apps/chat/projects \
    -H 'anthropic-version: 2026-10-21' \
    -H "Authorization: Bearer $ANTHROPIC_API_KEY" > projects.json
```

**Comment 1: request shape, approved.** Apart from the redirect to a file, this is the minimal form of the call: a GET to the endpoint URL with two headers and no query parameters.

**Comment 2: authentication, approved with a check.** Sending the key as a bearer token in the `Authorization` header is right. Please confirm that the key stored in `ANTHROPIC_API_KEY` has the `read:analytics` scope, because the endpoint requires it.

**Comment 3: version header, no change needed.** The `anthropic-version` header is optional on this endpoint. Sending it with the value `2026-10-21`, as this job does, matches the endpoint's reference example.

**Comment 4: pagination, change requested.** The job saves a single response. A page holds 100 results by default, so a larger result set is cut short. Each response carries `next_page`, an opaque string that should be handed back unchanged as the `page` query parameter of the following request. A null `next_page` signals that no more results exist. The follow-up request looks like this, with `NEXT_PAGE` holding the value from the previous response:

```bash
curl -G https://api.anthropic.com/v1/organizations/analytics/apps/chat/projects \
    --data-urlencode "page=$NEXT_PAGE" \
    -H 'anthropic-version: 2026-10-21' \
    -H "Authorization: Bearer $ANTHROPIC_API_KEY"
```

Wrap that request in a loop that ends when `next_page` comes back null.